A turn-scoped system message in the Claude API is an entry in the `messages` array that has `role: "system"` and `clear_at: "next_user_message"`. The API clears it once a later user message exists. If the same message is appended on every turn, the earlier copies are cleared and the model reads only the newest. The feature is in beta, behind the header `mid-conversation-system-clear-at-2026-08-21`. A Python example, where `BATCH_NUDGE` is a string holding the instruction:

```python
messages.append(
    {"role": "system", "content": BATCH_NUDGE, "clear_at": "next_user_message"}
)
```